Henrik leads a small backend team and wrote a Bash script that shows a link to the team's repository at the bottom of Claude Code. He printed the line with `echo -e`. It worked for him, but he shares the script with teammates who use other shells, and he wants the link to come out the same for everyone.

For a Claude Code status line, the bar that displays a configured script's output, a link depends on OSC 8 escape codes written with backslashes, such as `\e` and `\a`. `printf '%b'` interprets backslash escapes more reliably than `echo -e` across different shells, so Henrik should switch the output line to it:

```bash
printf '%b' "[$MODEL] 🔗 \e]8;;${REMOTE}\a${REPO_NAME}\e]8;;\a\n"
```

Here `MODEL` holds the model's display name, `REMOTE` the HTTPS repository address, and `REPO_NAME` the visible link text.